`claude_science_managed_network_allowlist_enabled`, a Boolean returned by the Compliance API's `GET /v1/compliance/organizations/{organization_id}/settings`, says whether the organization manages the network allowlist for the standalone Claude Science desktop app. False means that every member manages an allowlist of their own. Another Boolean, `claude_science_local_work_import_enabled`, says whether members can import Claude Science work into their account in the organization. It applies to work that is saved on the member's computer under another sign-in.